**Why a separate directory for each MCP tunnel install?**

*Curious about the reasoning. I'm adding a second Claude Enterprise MCP tunnel stack, haven't settled on Helm or Docker Compose, and would like to keep my files together.*

Each tool has its own reason. With Helm, the existing install has a `values.yaml` and a `rendered.yaml`, and working in a new directory lets it keep those files.

With Docker Compose, the directory is the name. Compose names a project after its directory, so the deployment directory, the one that holds `docker-compose.yaml`, takes the new install's name, for example `mcp-tunnel-3`. That matters because reusing the name of an existing `mcp-tunnel` install can replace the running stack.